A product-catalog importer asks Claude to push batches of item descriptions into a store through a tool. Each call carries thousands of words, and each reply is a one-line confirmation. After turning on pruning of old tool output, the developer sees barely any saving.

The cause is the default behavior of `clear_tool_uses_20250919`, the tool result clearing strategy in the Claude API's context editing beta. Out of the box it clears only tool results, which here are tiny. The bulk sits in the tool calls, meaning the tool use parameters.

Setting `clear_tool_inputs` to `true` makes the strategy clear both the results and the calls. In the Python SDK's `client.beta.messages.create`:

```python
betas=["context-management-2025-06-27"],
context_management={
    "edits": [{"type": "clear_tool_uses_20250919", "clear_tool_inputs": True}]
},
```

An agent whose earlier call parameters should stay visible to Claude can leave the option unset.